**On, off, up-front thinking off**

These are the three thinking settings that a Claude latency experiment draws from, and a model is tested only with the ones it accepts. Effort works likewise: all accepted levels, no others. To learn what is accepted, read the current Thinking, Effort Parameter and Models Overview documentation. An older model needs a reason to appear, either that the project runs it today or that the user requested it, whereas every callable current-generation model is in. The result is the layout of the model x effort x thinking sweep.